A solo litigator is working late on a case in a state court. His research database turns up almost nothing about how that court treats waiver, and he half expects his assistant to supply an answer from memory.

The privilege-log-review skill in Anthropic's claude-for-legal repository (litigation-legal plugin) forbids that under a rule it calls "No silent supplement." If the configured legal research tool, whether Westlaw, CourtListener, Trellis, Descrybe or a firm platform, returns few or no results for the forum's rule, waiver doctrine or local variant, Claude is told to report what was found and stop. It is not to fill the gap from web search or model knowledge without asking. The reason given is about who decides: "A lawyer decides whether to accept lower-confidence sources; the skill does not decide for them." The litigator therefore chooses the next step himself.